**Q: `between_tools` plus `xhigh` on Claude Sonnet 5.5 gives a 400. Why?**

That pairing isn't allowed. On Claude Sonnet 5.5, `thinking: {"type": "between_tools"}` is the way to get a response without up-front thinking (use it rather than `"disabled"`), and it works only at `low`, `medium` and `high` effort. At `xhigh` or `max` it returns a 400 error. The same error appears if a per-message `output_config.effort` sets a different level mid-conversation while `between_tools` is on. In those cases use adaptive thinking, the default. A valid pairing in Python:

```python
client = anthropic.Anthropic()

response = client.messages.create(
    model="claude-sonnet-5-5",
    max_tokens=4096,
    messages=[{"role": "user", "content": "Name three sorting algorithms"}],
    thinking={"type": "between_tools"},
    output_config={"effort": "low"},
)
```